**Is `block.Input` already decoded for me, like a map I can index into?**

It isn't: `block.Input` is a `json.RawMessage`, so it holds unparsed JSON. In a manual tool-use loop with the Claude Go SDK (`github.com/anthropics/anthropic-sdk-go/v2`), you decode the arguments yourself. Get the `anthropic.ToolUseBlock` variant through `block.AsAny()`, read the raw JSON string with `variant.JSON.Input.Raw()`, and unmarshal it into a struct whose `json` tags match the property names in your tool's input schema.

```go
switch variant := block.AsAny().(type) {
case anthropic.ToolUseBlock:
    var in struct {
        City string `json:"city"`
    }
    if err := json.Unmarshal([]byte(variant.JSON.Input.Raw()), &in); err != nil {
        log.Fatal(err)
    }
    fmt.Println(in.City)
}
```